**Q: I'm new to this. Once I hook up Microsoft 365 to the Claude for Manufacturing plugin, where do the things it produces end up?**

They come back to you. In Anthropic's Claude for Manufacturing plugin, Microsoft 365 is read-only by default. The plugin uses that connector for documents, mail and the export landing folder, and its outputs are returned as files and pages that you place yourself. The README names one exception: the plugin's two dashboards, which live privately in your own Claude artifact store. The scheduled Morning plant pulse chain (`data-consolidate` followed by `daily-production-report`) keeps its dashboard in that store and writes to no system of record, which is the reason the README gives for it being safe to run unattended overnight.